Some questions in an aquarium-care app have a one-line answer, such as a tank temperature, while others rest on a whole paragraph about setting up a filter. The developer wonders whether to store each care sheet twice, once cut into sentences and once into paragraphs, so that evidence comes in the right size.

One copy is enough with the citations feature of the Claude API. When a document has `citations.enabled=true`, the API "chunks" its contents, and the chunks define the minimum granularity of possible citations. A chunk is the smallest unit, not the largest. With sentence chunking, which plain text and PDF documents get automatically, a model such as `claude-opus-5-6` can cite a single sentence or chain multiple consecutive sentences to cite a paragraph or longer passage. The developer sends each care sheet as a plain text `document` block, and both kinds of question are served.